Hana administers a university lab workstation where Docker runs without root privileges. Her health check comes back clean, but every attempt to start an agent sandbox dies after a short wait, and she wants to know why.

She is running the `openshell/` demo from anthropics/claude-quickstarts, where the script `on-work.sh` creates an NVIDIA OpenShell sandbox for a claimed Managed Agents session. About 15s after `(creating)`, it exits 1 with `ControlSupervisorStartFailed: Docker supervisor exited before becoming ready` and `failed to connect to OpenShell server`.

Rootless Docker is the cause. Each sandbox has a supervisor container that uses host networking and dials the OpenShell gateway on `127.0.0.1`. Under rootless Docker, that address is RootlessKit's loopback, not the host's, so the supervisor never reaches the gateway. `openshell doctor check` passes anyway, so Hana's clean result does not rule this problem out.